`otlp_resource_attributes` is a configuration key of the Claude for M365 add-in (Claude for Excel, PowerPoint, Word, and Outlook). It attaches attributes of your choice to the OpenTelemetry resource of every span and log record that the add-in exports to your organization's own collector. Typical uses are a collector or tracing backend that routes or filters on resource attributes, and recording which team or user a span belongs to. The attributes stay off the metrics that the add-in reports to Anthropic. When users sign in with a Claude account, the add-in ignores the key.